# Briefing: Troubleshooting the nf-core Sarek Pipeline

**Scope.** This briefing summarizes what the nextflow-development skill's troubleshooting reference advises for Sarek runs, along with its general advice on failed container pulls. The skill is part of the bio-research plugin in Anthropic's knowledge-work-plugins GitHub repository.

**BQSR failures.** When BQSR (base quality score recalibration) fails, the known sites for the genome should be checked. With a non-standard reference, the step can be skipped by adding `--skip_bqsr`.

**No variants from Mutect2.** An empty result from Mutect2 calls for verifying how tumor and normal samples are paired. The `status` column of the samplesheet should be checked too: a normal sample is coded 0 and a tumor sample is coded 1.

**Memory on whole genomes.** If Sarek runs out of memory on whole-genome sequencing (WGS) data, the recommended flags are these:

```bash
--max_memory '128.GB' --max_cpus 16
```

**DeepVariant on a GPU.** GPU issues with DeepVariant have two responses. One is to ensure that the NVIDIA Docker runtime is configured. The other is to use CPU mode, which the reference notes is slower.

**Container pulls.** A failed container pull is listed among general pipeline failures rather than as a Sarek problem. The advice is to check network connectivity and to try `-profile singularity`, which uses Singularity instead of Docker. For offline use, the pipeline is downloaded with `nf-core download <pipeline> -r <version>`.